An orchard co-op's developer is documenting the outbound requests of a harvest-planning agent for teammates. She has written "the chat so far" under contents, and she wonders whether a request also says which run it belongs to.

It does when the destination is the Claude API. A self-hosted Claude Managed Agents server sends the conversation so far, with tool inputs and tool results, to its inference provider on every model call, and the Claude API is the default provider. A call to the Claude API additionally carries three identifiers:

1. the ID of the session that the call belongs to;
2. the ID of that session's agent;
3. the ID of that session's environment.

The co-op kept the default provider, so her entry becomes four items: the conversation and those three IDs. The statement about IDs is specific to calls that go to the Claude API.